An invoice-matching agent for a building-supplies wholesaler was prototyped on a laptop and is now also deployed to a cluster. The developer needs to know how to aim a client at each copy.

For the laptop, which runs the self-hosted Claude Managed Agents quickstart stack, the address is local port 8400. From the directory holding `.env`:

```bash
export ANTHROPIC_BASE_URL=http://127.0.0.1:8400
export ANTHROPIC_API_KEY=$(grep '^CMA_SERVER__API_KEY=' .env | cut -d= -f2)
```

The Kubernetes deployment is reached through the same pair of variables, `ANTHROPIC_BASE_URL` and `ANTHROPIC_API_KEY`, set for that deployment. It adds one condition: its port-forward has to stay running while he works. In both cases the official SDK and the `ant` CLI pick the values up from the environment, and the key is the server API key rather than a Claude API key.